At the start of each Claude Code session, a mobile game developer pastes the same two notes: the project's release checklist and his personal way of writing commit messages. Custom Agent Skills replace the pasting. In Claude Code, a custom Skill is a directory on the filesystem holding a `SKILL.md` file, and Claude discovers and uses it automatically. Nothing is uploaded through an API.

Location sets the kind of Skill. Personal Skills go in `~/.claude/skills/`, which suits the commit habits, and project Skills go in `.claude/skills/`, which suits the checklist. Each `SKILL.md` opens with YAML frontmatter carrying the required `name` and `description`:

```markdown
---
name: release-checklist
description: Steps for preparing a game release. Use when the user asks to prepare a release.
---

# Release Checklist

## Instructions
Update the version number, then write the release notes.
```